**Where Safety Cases go when the customer holds the bucket**

Safety Cases (possible misuse flagged by automated review) land in the end customer's bucket when that customer holds their own key and bucket under Enterprise Frontier Safeguards (EFS). A platform on Claude Models on Google Cloud (Google managed) arranges this by first asking its Anthropic account team for the complete procedure. It then sets both resources on the customer's user profile. EFS is a beta feature, and so is the interface that makes the change: the data controls API.